**How to take a plugin from submission to a live listing in the Claude directory**

These steps follow a plugin through the submission portal that Anthropic provides for the Claude directory.

1. **Confirm your plan.** Anthropic's new portal is open to developers on paid Claude plans.

2. **Send the submission.** Validation and a safety scan run on each plugin as soon as you send it through the portal.

3. **Watch the review.** Your plugin's review status appears in the portal. The portal also shows recommended changes, so look there to see what is suggested for your plugin.

4. **Choose the release moment.** Once the plugin has been approved, you decide when to publish it.

5. **Read the usage analytics.** These apply once the plugin is live. They break installs down by product surface and by version, report how often your listing is viewed, and show which searches lead people to it.

The portal gives you different information at different stages. Before publication, the things to follow are the review status and the recommended changes. After publication, usage analytics cover the live plugin, with installs, listing views and the searches behind them. The step between those stages, publishing, is the one whose timing is in your hands after approval.